**Q: Someone told me prompt caching and Claude batches are mutually exclusive. True?**

That's mistaken. The Message Batches API supports prompt caching, where content marked with `cache_control` can be reused across requests, and the two pricing discounts can stack.

What a batch can't offer is a guaranteed hit. Its requests are asynchronous and can be processed concurrently and in any order, so cache hits are best-effort. Users typically see hit rates between 30 percent and 98 percent, depending on traffic patterns. To improve the odds, put identical `cache_control` blocks in every request, share as much cached content as possible, and keep a steady stream of requests so entries don't expire after their 5-minute lifetime.